Each Friday, a team lead asks Sofia whether the Claude prompt they run on Amazon Bedrock improved that week. She has individual scores for dozens of test cases but no single figure to report.

An average across the dataset gives her one. Claude Academy's Claude with Amazon Bedrock course computes it in Python with `run_eval`:

```python
from statistics import mean

def run_eval(dataset):
    results = []

    for test_case in dataset:
        result = run_test_case(test_case)
        results.append(result)

    average_score = mean([result["score"] for result in results])
    print(f"Average score: {average_score}")

    return results
```

`run_test_case` runs the prompt on one test case, has a model grader (another AI model that assesses quality) score the output, and returns a dict containing "score". `run_eval` collects those dicts, averages the scores with `mean` from `statistics`, prints the average and returns the results. Sofia gets a concrete metric for tracking prompt performance over time, with the caveat that model graders can be somewhat inconsistent.